A new hire at a solar-panel monitoring company is asked to sort out how people and programs sign in to Claude Platform. So far everyone has copied whatever the first prototype did, and she wants to know the full set of choices before proposing anything.

Claude Platform offers three kinds of credentials:

1. API keys
2. Interactive OAuth login
3. Workload Identity Federation, abbreviated WIF

Each has its own cases for use, so the decision needn't be a single answer for the whole company. Her practical step is to list every caller, such as the engineers at their laptops, the nightly report job and the customer-facing service, and then compare each one against the Claude Platform authentication overview, which describes the three options and when to use each. The proposal can then name one credential kind per caller.